# Decision Guide: Does Pagespool's Video to Text Plugin Fit the Job?

Video to Text is a transcription plugin from Pagespool in the Claude marketplace. These questions check a task against what its listing states.

**Is the goal to have the words of a recording as text?** That is the stated use of the plugin's video-to-text component. Its description reads, in part, "Use when somebody wants the words of a recording as text."

**What kind of file is it?** Both video files and audio files are named in the video-to-text description, even though the plugin's title mentions only video.

**Can the recording be attached or linked?** Those are the two ways to hand it over. The user either attaches the video or provides a link to the file.

**Which output is needed?** The video-to-text component produces a clean transcript with times and speakers, or it produces subtitles in SRT format. Subtitles have a condition attached: they are made only if the user asks for them.

**What comes with the plugin?** There are two components. Besides video-to-text, the plugin includes "Pagespool for Video Transcription," which connects to api.pagespool.com.

**Does it matter who the developer is?** Video to Text carries the "Verified" developer tier. In the Claude marketplace, that label means the plugin comes from a developer whose identity Anthropic has verified. The maker shown on the listing is Pagespool.